**How long each poll waits**

An online furniture shop has a support agent built on Claude Managed Agents (beta), with tools running in a self-hosted sandbox environment. Its TypeScript dispatcher uses `new WorkPoller()`, the SDK helper that polls the work queue and hands over each claimed session. The developer wants the dispatcher to keep listening through quiet hours, so he plans a five-second wait per request and a retry loop of his own.

Neither piece is right. The wait is set by `blockMs` (`block_ms` in Python, `BlockMs` in Go): the number of milliseconds that each poll waits for work to arrive before returning. Valid values run from 1 to 999, so 5000 is out of range. Left unset, it is a 999ms long-poll. The retry loop is redundant too, because the helper polls again automatically.